**The `configs` field of the browser toolset**

`configs` is an optional field on the `browser_toolset_20260801` entry in the beta Claude Messages API. It holds sparse overrides for members of the browser tool family, keyed by member name. Sparse means that only the members being changed need a key, because a member's defaults apply wherever its key is absent. Leaving the field out, setting it to `null` and setting it to `{}` are all equivalent, so these three entries mean the same thing:

```json
{"type": "browser_toolset_20260801"}
```

```json
{"type": "browser_toolset_20260801", "configs": null}
```

```json
{"type": "browser_toolset_20260801", "configs": {}}
```